An export built on the remote session list, the Compliance API's listing of cloud sessions for Claude Enterprise organizations, is incomplete for one type of scheduled work. Most runs of Claude Code cloud scheduled tasks are absent from the list, so they are absent from the export as well. One exception exists: the list can return a run that belongs to a project in the new projects experience.